**Q: Any downside to adding every bastion we have to Claude Desktop's SSH allowlist, just so that connections never fail?**

Yes. Users can start a session on any host in `sshHostAllowlist`, the list of hosts allowed for SSH remote sessions, and that includes a host that you added only as a jump host. Such a session receives your organization's inference credential, where Claude Desktop passes one. For that reason, list only the jump hosts (bastions) on which you would also let users run sessions. The need to list them comes from Claude Desktop 3.1623.0 or later, which checks jump hosts against the allowlist.